Kostiantyn Vlasenko had never navigated the Apple Developer Program before shipping his app Respiro, so he used Claude to guide him step by step, sending a screenshot whenever he got stuck. He took the same approach with third-party services such as Sentry for logging and Amplitude for analytics. In Anthropic's May 1, 2026 profile, he said Claude got it on the first try 99 percent of the time; otherwise he refined and clarified his prompt and had the result within a few more tries.